**Tool runner availability: seven SDKs, and Rust is not among them**

The tool runner is Anthropic's beta SDK helper that runs tools when Claude calls them, handles the request/response cycle and manages conversation state. It ships in the Python, TypeScript, C#, Go, Java, PHP and Ruby SDKs. The Rust SDK has no tool runner, which also means it has no runner shortcut for fetching a final message. Rust programs do tool use through the manual loop, where the application itself handles tool calls, tool results and the conversation.